Admitting exactly one Azure managed identity to the Claude API is the default goal of an Anthropic federation rule for v2.0 Microsoft Entra tokens, and the claim for it is `oid`. To admit all workloads sharing one app registration, match the calling identity's client ID in `azp`. That choice widens nothing for a managed identity, whose client ID is unique to it, making the two claims equivalent. In both cases, copy the token's `aud` value (the audience app registration's client ID, the `<APP_ID>` GUID) exactly into the rule's `audience` field.